Before assigning an organization role through Anthropic's API, find out which kind of organization you are working with. In a Claude Console organization, the five roles run from `user` through `claude_code_user`, `developer` and `billing` to `admin`. A Claude Enterprise (claude.ai) organization uses a different role set altogether, and programmatic assignment there is limited to two values, `user` and `managed`.